# Moving from the Claude Console to files: a migration walkthrough

A team has built an agent in the Claude Console and now wants it in Git, managed by `ant apply` (`ant` CLI 1.30.0 or later), which syncs Claude API resources with files and records their IDs in the lockfile `claude-lock.json`.

**Step 1: export the agent.** Retyping its configuration into `agents/reviewer.md` and applying it would produce a second agent. `ant apply` manages only what the lockfile lists, and it has no way to adopt a resource made in the Console or with `ant beta:agents create`. The Console's **Export as code** download carries its own `claude-lock.json`, so applying that download updates the original resources.

**Step 2: reference what stays outside.** If a file needs an agent or skill that the project doesn't manage, give its ID (`agent_...`, `skill_...`) where a relative path would go. Other values, for example `{type: anthropic, skill_id: xlsx}`, pass through to the API unchanged.

**Step 3: edit and reapply.**

```bash
ant apply
```

With no arguments, the command reconciles each file that the lockfile tracks. In a terminal it also shows untracked resource files found under the lockfile's directory and asks whether to add them. Removing a field from a file clears it only where the API permits clearing. Fields that can't be cleared, and fields the file never set, hold their present values.

**Step 4: stop editing in the Console.** An edit, archive or deletion made outside the files blocks the next plan, which ends with `This plan cannot be applied:` and a reason. The command exits with `refusing to apply`. Adding `--force` overwrites the outside edit or creates a replacement resource.